`AWS_REGION` and `AWS_BEARER_TOKEN_BEDROCK` are the two environment variables to handle when setting up the SDK for Claude Managed Agents on Amazon Bedrock (beta). Set `AWS_REGION` to a region where Claude Managed Agents is available. Unset `AWS_BEARER_TOKEN_BEDROCK`, which makes the client sign requests with your AWS credentials. Those credentials should belong to an IAM role.